**Boxes, smears, or wrong glyphs in Claude Code output**

Corrupted characters while running Claude Code in an editor's built-in terminal most likely come from that terminal's GPU renderer. This applies to the integrated terminals of VS Code, Cursor, and Devin Desktop. The fix is to turn GPU acceleration off, which means giving `terminal.integrated.gpuAcceleration` the value `"off"`. You can edit it manually in the editor's settings and then reload the window, or let Claude Code make the change by running `/terminal-setup` inside a session.